**Keeping the open file out of messages in VS Code**

A developer using Claude Code in VS Code who does not want the open file added to their messages got a switch for that on September 14, 2026, in version 2.1.271. One limit applied, since any selected text continued to be attached regardless. The switch was the extension's Attach Open File setting, and the open file was left out when it was turned off.